The end-to-end evaluation in the Claude Cookbook guide on retrieval augmented generation (RAG), published July 2, 2024, used Claude 3.5 Sonnet as a judge in its recorded run. For each test question, the judge compared the Generated Answer, produced by the RAG pipeline, with the Correct Answer, which served as the reference. Its verdict came back inside `<content>` tags, with the reasoning first and a true or false flag second:

```xml
<content>
<explanation>The Generated Answer is correct. ...</explanation>
<is_correct>true</is_correct>
</content>
```

A failing answer carried `<is_correct>false</is_correct>` in the same position.